**Moving a summarizing loop between clouds**

Porting an application that summarizes old turns and preserves recent ones raises the question of where the capability exists. On the AWS side there are three options: Amazon Bedrock, Amazon Bedrock (bedrock-runtime) and Claude Platform on AWS. Microsoft Foundry, Claude Models on Google Cloud (Google managed) and the Claude API complete the six. All of them offer keep-tail compaction as a beta, named `compact-2026-09-04`. A move to `bedrock-runtime` means calling the InvokeModel API and placing the beta inside the request body.